**Q: Someone on my team said we should look at "prompt caching" for our Claude app on Amazon Bedrock. What is that, in plain terms?**

Prompt caching is a feature that lets Claude reuse computational work from previous requests. Before Claude writes a reply, it does a good deal of processing on your input. Prompt caching keeps that work so that a later request with the same content doesn't have to repeat it. You gain two things from the reuse: Claude's responses arrive faster, and text generation costs less. The benefit depends on repetition, so the feature helps only when your app sends the same content to Claude more than once.